# Pairing session: when does an editor agent pick up a new fact-checker?

Two developers are working on Claude Managed Agents (beta). An `editor` agent has a `multiagent_20261001` block, the setting that lets it delegate, and names a `fact-checker` agent in the `predefined_agents` list under `subagents`.

**Ines:** I changed the fact-checker's system prompt, so it has a new version. Does the editor use it now?

**Tomas:** No. Updating an agent changes nothing in the agents that list it, under `subagents` or under `workflows`. The editor still references the version it had before.

**Ines:** But I never gave a `version` in that reference.

**Tomas:** An omitted `version` is resolved once, to the latest version at that moment. After that it stays put and ignores later versions.

**Ines:** When is "that moment"?

**Tomas:** There are two occasions. One is the creation of the listing agent, here the editor. The other is any update to the editor that includes that `predefined_agents` list.

**Ines:** I renamed the editor this morning, after the prompt change.

**Tomas:** That request carried no list, so the reference was not set again. Update the editor and send the list so that it references the new fact-checker version.

**Ines:** The list also holds a translator agent. Since this block type merges, can I send the fact-checker alone?

**Tomas:** Send both. Even in a merged update, a `predefined_agents` list that you send replaces the stored one, so the translator would be dropped. The other overwrite to watch is a setting sent with a new `type`, such as `{"type": "disabled"}`. It replaces the stored setting, and the fields it leaves out take their defaults.

On Amazon Bedrock, some agent behavior works differently.